While reviewing saved transcripts for a car-repair advice chat, a Go developer finds replies that start with an unfamiliar `fallback` block and begins writing code to scrub those blocks before each save.

The scrubber isn't needed. The Claude Go SDK's client-side fallback middleware (beta), `betafallback.BetaRefusalFallbackMiddleware()`, adds a `fallback` block at each handover from a refusing model to the next listed model. It also removes those blocks from the history before it sends a request, so responses can be stored unchanged.

Thinking blocks in turns that have no `fallback` block pass through as they are, and the API drops the ones the fallback model can't read.

Two limits apply. A client without the middleware sends `fallback` blocks as they are, and the API then needs a `server-side-fallback` beta. Also, how much else is cleaned from a turn containing a `fallback` block differs by SDK.